**Waiting with a timeout while callbacks keep flowing**

To wait for a Zoom Windows SDK callback and still be able to give up, the waiting loop cannot block. An outer loop such as `while (!g_authenticated && !g_exit)` empties the message queue on every pass:

```cpp
MSG msg;
while (PeekMessage(&msg, NULL, 0, 0, PM_REMOVE)) {
    TranslateMessage(&msg);
    DispatchMessage(&msg);
}
```

It then compares elapsed time from `std::chrono::steady_clock` with a limit, 30 seconds in the example, after which it returns false. A 100 millisecond sleep keeps the CPU from spinning. The Zoom plugin's Windows message loop guide lists this as Pattern 1, non-blocking with `PeekMessage()`, and recommends it.